**Q: Which law does the ip-legal infringement-triage skill use for trade secrets: federal or state?**

Both. In trade secret mode, the `infringement-triage` skill in Anthropic's claude-for-legal repository has Claude apply the Defend Trade Secrets Act (18 U.S.C. § 1836 et seq.) for federal purposes. For state law, it applies the applicable state UTSA. Where a jurisdiction is non-UTSA, Claude uses that state's common-law test, and the skill names New York and Massachusetts among those jurisdictions. Jurisdiction is one of the items collected in the skill's common intake. These standards frame the opening question of the mode, "Was it a secret?", which Claude answers with flags, leaving the decision to the attorney.